**Porting guide: store-backed session operations from TypeScript to Python in the Claude Agent SDK**

A session store is a `SessionStore` adapter that holds Claude Agent SDK transcripts in an external backend. Both SDK languages can operate against one, but they expose the ability differently.

In TypeScript, each function below accepts a `sessionStore` option. When the option is provided, the function works against the store instead of the local filesystem. In Python, `query()` uses a store through the `session_store` field of `ClaudeAgentOptions`, and the other operations have separate functions that take the store as an argument.

| TypeScript, with `sessionStore` | Python |
|---|---|
| `query()` | `query()` with `session_store` in `ClaudeAgentOptions` |
| `startup()` | No equivalent |
| `listSessions()` | `list_sessions_from_store()` |
| `getSessionInfo()` | `get_session_info_from_store()` |
| `getSessionMessages()` | `get_session_messages_from_store()` |
| `renameSession()` | `rename_session_via_store()` |
| `tagSession()` | `tag_session_via_store()` |
| `deleteSession()` | `delete_session_via_store()` |
| `forkSession()` | `fork_session_via_store()` |
| `listSubagents()` | `list_subagents_from_store()` |
| `getSubagentMessages()` | `get_subagent_messages_from_store()` |

Two points deserve attention during a port. First, converting a name to snake case is not enough. The standalone Python functions, such as `list_sessions()`, read local session files. A TypeScript call to `listSessions()` with a `sessionStore` becomes `list_sessions_from_store()` in Python, not `list_sessions()`. The Python functions that list or get data end in `_from_store`, while rename, tag, delete, and fork end in `_via_store`.

Second, TypeScript code that passes a store to `startup()` has no direct translation, because `startup()` does not exist in the Python SDK.